"I can build from what I have, but the chronology will be incomplete. Anything else to point me at? Key emails, contracts, internal memos, production letters?" Claude is told to ask this when documents look thin after three earlier steps: checking session-provided file paths, drive links and email exports, then the default matter folder expanded for the slug (for example `G:/Legal/Matters/acme-v-us-2026`), then the entries of the `Document storage` table in CLAUDE.md that the matter might touch. That sequence is Step 1 in `--matter` mode of the `/chronology` skill, from the litigation-legal plugin in Anthropic's claude-for-legal repository.